The browser tool in Anthropic's claude-quickstarts `browser-use-demo`, which lets Claude automate a browser through Playwright, has seven web-specific actions. They are `navigate`, `read_page`, `get_page_text`, `find`, `form_input`, `scroll_to` and `execute_js`. None of the seven is available in computer use, which provides general desktop control for any application.